No error appeared, and that was the confusing part. A museum's collections agent fetched a 5 MiB inventory of ceramics, then wrote a summary that never mentioned several hundred objects. The developer confirmed that the inventory tool had sent every record.

The agent runs on self-hosted Claude Managed Agents and reaches the inventory through a Model Context Protocol (MCP) server, which gives agents tools for working in another system. Long results from MCP tools are shortened. The self-hosted server stores up to 8 MiB, but the model might read only part of it. A 5 MiB reply therefore passes without refusal, since only responses over 8 MiB turn into an error, and it can still reach the model incomplete.

For work that depends on every record, the developer can redesign the tool to return smaller slices, for example one gallery or one accession year per call.